`client.files().download(entry.id())` fetches a Managed Agents session file in the Anthropic Java SDK. The method sits on `client.files()`, whereas the session-scoped listing that supplies `entry` runs on `client.beta().files()`. Open the download in a try-with-resources block, then copy `download.body()` to disk with `Files.copy`. In this snippet `outDir` is a local directory `Path`.

```java
try (var download = client.files().download(entry.id())) {
    Files.copy(download.body(), outDir.resolve(entry.id()), StandardCopyOption.REPLACE_EXISTING);
}
```